Capital letters set Go apart when the Anthropic SDKs are compared on Claude Managed Agents (beta). Where Python code writes `client.beta.agents` in lowercase, Go code capitalizes both segments after the client:

```go
client.Beta.Agents
```

A Go developer handling Managed Agents events will also meet type names that open with `BetaManagedAgents`, the prefix the SDK gives its event types. These spellings come from the Anthropic Go SDK, published on GitHub as `anthropic-sdk-go`.